An application that condenses its own chat history before the next Claude API request has to say which details the summary must carry forward. For Claude Fable 5.1, explicit retention rules work well, and a recommended prompt exists for this job: it asks for a summary in `<summary></summary>` tags and names six categories to preserve. That prompt is the client-side summarization instruction. Applications on server-side compaction get the same kind of retention guidance from the feature itself.